**The model says web search is supported, but my request was rejected anyway. What gives?**

A true value there describes the model, not your organization. In the Claude Models API, `capabilities.server_tools` covers two server tools, web search and code execution, and a supported tool can still be refused for your organization, for instance when an admin has turned web search off. The flags are also broad. `web_search` and `code_execution` each turn true if the model supports at least one version of that tool, which need not be every version. The overall `supported` flag is true when the model supports at least one of the two tools.